An administrator at a retail company wants both a mandatory company login for Claude Code and gateway tokens for a few teams. After he ships both, those teams report `This machine's managed settings require a first-party login`, and he looks for a setting that allows the mix.

Claude Code has no such combination. Forced-login managed settings and gateway credentials (`ANTHROPIC_API_KEY`, `ANTHROPIC_AUTH_TOKEN`, or `apiKeyHelper`) can't be used together, so one side has to go.

If the LLM gateway credentials should work, he removes `forceLoginMethod`, `forceLoginOrgUUID`, and `forceLoginGatewayUrl` from managed settings. If the enforced login should stay, the gateway credential is removed from each machine and developers use the sign-in the managed settings require.